**`users.sign_out` and `users.remove` (Anthropic Python SDK, beta)**

`client.beta.organization.users.sign_out(user_id)` signs out an organization user. It sends POST /v1/organizations/users/{user_id}/sign_out and returns a `BetaOrganizationUser`. `client.beta.organization.users.remove(user_id)` is a different action that removes the user: it sends DELETE /v1/organizations/users/{user_id} and returns `UserRemoveResponse`. Both methods sit in the SDK's beta namespace, and `user_id` is their only argument.

```python
# client: an SDK client
client.beta.organization.users.sign_out(user_id)
client.beta.organization.users.remove(user_id)
```